`handbook-updates`, a skill in Anthropic's employment-legal plugin, rests on one premise: handbook changes have ripple effects. The skill's own example is a change to the PTO (paid time off) policy, which also affects the final pay calculation, the leave policy cross-reference and three state supplements. Its stated purpose is to find those ripples "before they become inconsistencies" in the employee handbook.